**Do I generate `tool_use_id` myself?**

*When returning a result to the Claude Messages API, can I make up a fresh ID for the `tool_result` block?*

Copy it from Claude's call. The `tool_use_id` on a `tool_result` block, which carries your tool's output, has to repeat the `id` of the `tool_use` block it answers. Suppose Claude's response contains this call:

```json
{
  "type": "tool_use",
  "id": "toolu_01T1x1fJ34qAmk2tNTrN7Up6",
  "name": "get_weather",
  "input": { "city": "San Francisco" }
}
```

The result then uses the identical string:

```json
{
  "type": "tool_result",
  "tool_use_id": "toolu_01T1x1fJ34qAmk2tNTrN7Up6",
  "content": "Morning fog, then sun. High of 64°F, wind 15 mph."
}
```

The response also has a top-level `id`, such as `msg_014p7gG3wDgGV9EUtLvnow3U`. The one to copy is the `id` inside the `tool_use` block.